**I assumed Claude only ever responds when I open a chat. A friend says Claude Duet messages her first. Is that right?**

Your friend is right. What you describe is how the Claude app works: it waits for you to open a chat, and then you work on something alongside Claude. Claude Duet, a separate app in research preview, comes to you instead.

Each morning Claude Duet sends a short brief covering the most important items in your email and calendar. Through the rest of the day it keeps tabs on the apps you've connected, and it messages you when something needs your attention. It checks those accounts at set intervals rather than continuously, so an urgent item can arrive between checks and not be flagged right away.